**`BetaCloudConfigParams` won't resolve when I look for it in `com.anthropic.models.beta.agents`. It's a Managed Agents class, so shouldn't it be there?**

It lives in a different package. The Anthropic Java SDK keeps the Claude Managed Agents environment classes in `com.anthropic.models.beta.environments`. Three of them are used together when you create a cloud environment with limited networking:

```java
import com.anthropic.models.beta.environments.BetaCloudConfigParams;
import com.anthropic.models.beta.environments.BetaLimitedNetworkParams;
import com.anthropic.models.beta.environments.EnvironmentCreateParams;
```

`EnvironmentCreateParams` is the object passed to `client.beta().environments().create(...)`. `BetaCloudConfigParams` goes into its `.config(...)` call, and `BetaLimitedNetworkParams` goes into the cloud config's `.networking(...)` call. Note that `EnvironmentCreateParams` has no `Beta` prefix, although it shares the same beta package as the other two.